**Q: I'm new to managing Claude for my company. Am I right that Anthropic pitched its December 2026 roadmap review as filling a gap that release notes leave?**

Yes, that was Anthropic's own framing. On its page for the webinar "Claude Rearview Roadmap Review: December 2026," Anthropic said that Claude ships every month across chat, Cowork, Claude Code and the Claude Platform, and that "release notes can't tell you which changes matter for your org." It also argued that an organization's rollout plan depends on knowing what has changed and what matters the most. The webinar, scheduled for December 17, 2026, was offered as the product team's live look back at what shipped and what each change means for admins and users.